The procedure called "Check each tunnel," used when responding to a compromised Claude Enterprise MCP tunnel, has four steps in a fixed order:

1. List the certificate authorities (CAs) in use.
2. Add any other CA that a proxy might still serve.
3. Allow for a CA that you have no record of.
4. Compare the list with the tunnel's page, which the Owner does.

The first three steps prepare the list of expected CAs. In the last, the Owner holds that list against **Certificates** and checks each token.